`WebSearchTool20250305()` is the web search tool to use in the Anthropic C# SDK for models older than Claude 4.6, for Vertex, and for Foundry deployments hosted on Azure. Outside those cases, Claude 4.6 and later models, Fable and Mythos included, use the variant with dynamic filtering:

```csharp
new ToolUnion(new WebSearchTool20260318())
```

Web search is a non-beta feature of the Claude API and is called through `client.Messages.*`.